Teams reaching Claude through Microsoft Foundry, Claude Platform on AWS, Amazon Bedrock, or Amazon Bedrock (bedrock-runtime) can have the SDK retry a refused request on another model. So can teams on the Claude API and on Claude Models on Google Cloud, whether Anthropic managed or Google managed. The feature that does it is client-side fallback, and its status on every one of these platforms is beta.